Some answers on a pet-supply retailer's new help pages cover cats when they should cover rabbits. An agent on Claude Managed Agents (beta) drafted them in a dynamic workflow run, a job that it spread over several threads under a workflow of its own writing. The developer wants to know what the offending helper was told.

A thread is a context-isolated event stream for one agent, and it exposes the workflow's handover in two places. The first input is an `agent.thread_message_received` event, found on that thread's own stream. It shows the assignment the helper started from. The prompt is the `system` on the thread's `agent`, and this reveals the workflow's wording only when the workflow defined that agent.

Checking both for the rabbit pages' thread takes no paid turn. They show what the helper was first given, though not the complete workflow, which the Claude API returns nowhere.